Before each release, a software team's QA bot must produce a test plan and a rollback checklist, each judged by different criteria. The developer's first idea is to hand one agent session both targets at once.

A Claude Managed Agents session (beta, header `managed-agents-2026-04-01`) supports only one outcome at a time, an outcome being a described result that a grader scores against a rubric. The two jobs can run in sequence instead. Define the test plan first, wait for its terminal `span.outcome_evaluation_end` event, and then send the second definition. An end event whose `result` is `needs_revision` is not terminal, because the agent starts another iteration. In the Python SDK, the second step looks like this:

```python
client.beta.sessions.events.send(
    session_id=session.id,
    events=[
        {
            "type": "user.define_outcome",
            "description": "Write the rollback checklist",
            "rubric": {"type": "text", "content": "- Every step names an owner"},
        }
    ],
)
```